**The Claude Science desktop app has closed**

The Claude Science desktop app was a standalone application for macOS, Windows and Linux, and it has closed. Claude Science is now part of Claude. Access to the standalone app ended on December 16, 2026, with a later date of January 8, 2027 for Enterprise. The app is no longer offered for download. Losing access does not delete the work a person saved in it, and that work can be added to Claude at claude.ai/move-claude-science.